To offer an agent an order lookup that your own code performs, describe four things: the kind of tool (`type`), what it is called (`name`), what it does (`description`) and what input it accepts (`input_schema`).

```json
{
  "type": "custom",
  "name": "get_order_status",
  "description": "Look up an order in the internal fulfillment system by order ID.",
  "input_schema": {
    "type": "object",
    "properties": {
      "order_id": { "type": "string", "description": "The order ID" }
    },
    "required": ["order_id"]
  }
}
```

Added to the agent's `tools`, this object is a custom tool declaration in Claude Managed Agents (beta).